**Conversation as a Way of Making Software: Claude Artifacts**

With Claude artifacts, a person describes an idea to Claude and receives a shareable app, tool or game. The person writes no code. Anthropic's claim, made in its announcement of June 25, 2025, is that "Artifacts turn anyone into an app creator." It reported in the same announcement that millions of users had already made more than half a billion artifacts since launch, with productivity tools and educational games among them.

To illustrate the shift, Anthropic pointed to the music producer Rick Rubin. His project, "The Way of Code," paired 81 meditations with interactive artifacts, and anyone can reshape those artifacts with Claude. In Anthropic's description, the project explores how conversation itself becomes a form of creative expression.

Starting from an existing piece is also one of the uses of the artifacts space, the area of the Claude app dedicated to artifacts. The space supports four activities. A user can look through curated artifacts for inspiration. An existing creation can be customized in minutes. Something new can be built from scratch through simple conversation. Finally, everything can be organized in one place.

Two of those activities produce something new, and they differ in where the work begins. Customizing begins with an artifact that already exists, while building from scratch begins with an idea told to Claude.